**Q: I gave Claude a big analysis in Claude Science and it came back with a list of steps instead of results. Is something broken?**

Nothing is broken. What you got is a plan. In Claude Science, which adds plugins and interactive viewers to Claude so that Claude can write and run code on your data in a chat, Claude may lay out a plan in two situations: when the work ahead is long, or when it has reached a decision that belongs to you. A large analysis fits the first case. The word "may" matters, because Claude won't necessarily present a plan every time. Read it over, then approve it so Claude starts, tell Claude what to change, or edit it yourself.